# Enabling citations and receiving them are separate matters

In a RAG (Retrieval-Augmented Generation) application, the developer retrieves passages and hands them to Claude. On Claude Platform, the `search_result` content block is the container for such a passage. It holds a `source`, a `title` and an array of text blocks, plus a `citations` setting. Every model accepts the block, so model choice plays no part in what follows. The differences come from the API.

## Messages API

Two delivery routes exist. A custom tool can return the blocks inside a tool result, or the application can place them straight into a user message. The `citations` field is optional here and citations are off by default. Once `citations.enabled` is `true`, any supported model, `claude-sonnet-5-5` for example, attaches references to the text blocks that draw on a result. All search results in one request must share the same setting, and a mix produces an error.

## Managed Agents

Only the tool route exists. The blocks travel in a tool result, for instance a `user.custom_tool_result` event. The `citations` field stops being optional: each block has to include it, and `enabled` should be `true`.

```json
{
  "type": "search_result",
  "source": "https://docs.company.com/setup",
  "title": "Setup Guide",
  "content": [{ "type": "text", "text": "Run the installer, then restart." }],
  "citations": { "enabled": true }
}
```

That required setting does not bring citations back out. The `agent.message` events that the agent emits contain none for search results, however the blocks are configured.

## Consequence

An application that must display which passage supports which sentence gets that data from the Messages API. An application built on Managed Agents can still give the agent its documents as search results, but it can't read citation references from `agent.message` events.